An organization that is on Claude Enterprise and wants a tool for producing on-brand decks, one-pagers or prototypes has one included already, by Anthropic's account. The statement appears on the page for an on-demand webinar featuring speakers from SimpliSafe and Anthropic, which tells Claude Enterprise customers that the product is theirs to use. That product is Claude Design, and the webinar is "Getting Started with Claude Design".